**Q: I've built multi-step workflows before. It looks as though the steps of the clinical-trial-protocol skill pass state through files rather than the chat. Is that the design?**

Yes, and the skill calls it step independence. In the clinical-trial-protocol skill from Anthropic's anthropics/healthcare repository, each subskill, the instruction file for one step, is designed to read only from waypoint files and not from conversation history. Waypoints are the JSON and markdown files that the skill stores in its `waypoints/` directory. Three further design goals apply to every subskill: it produces its complete output in a single execution, it does not depend on conversation context from previous steps, and it can be run standalone.